**Troubleshooting MCP app widgets: four symptoms and their fixes**

MCP app widgets run inside a sandboxed iframe with a Content Security Policy (CSP). The fixes here come from the widget-templates reference of the `build-mcp-app` skill, which ships in the mcp-server-dev plugin of anthropics/claude-plugins-official.

*Thumbnails do not load.* The iframe's CSP blocks remote `img-src`. Move the image fetch to the server: the tool handler downloads each thumbnail, embeds it as a `data:` URL in the JSON payload, and the widget renders from that URL. Add `referrerpolicy="no-referrer"` as a fallback.

*A link does nothing when clicked.* Both `window.open` and `<a target="_blank">` are blocked by the sandbox. Route outbound links through `app.openLink`.

*The carousel starts slightly misaligned.* The property `scroll-snap-type` can cause an initial render that is a few pixels off flush. Remove it and set `scrollLeft = 0` once the cards have rendered. The same guidance, listed among patterns that tested well, says to skip navigation chevrons, since users know how to scroll.

*A chart widget cannot parse its tool result.* In the display-only chart template, the tool result is a single text block, and it is not JSON from start to finish. It begins with a human-readable summary line, continues with a blank line (`\n\n`) and ends with the `JSON.stringify` output of the data points. The `app.ontoolresult` handler has to cut off the summary before parsing and drawing on the `<canvas>`:

```javascript
const text = content[0].text;
const jsonStart = text.indexOf("\n\n") + 2;
const points = JSON.parse(text.slice(jsonStart));
```

The added 2 moves the start position past the two newline characters.